Files are mounted in Claude Managed Agents sessions by ID, so local data has to be uploaded before a session can use it. In PHP, open the file for reading with `fopen($csvPath, 'r')`, label it with a content type such as `text/csv`, and read the ID from `$file->id` on the response. The handle is wrapped by `Anthropic\Core\FileParam`, and the method that sends it is `$client->files->upload()`.

```php
use Anthropic\Core\FileParam;

$csvPath = 'data.csv';
$param = FileParam::fromResource(fopen($csvPath, 'r'), contentType: 'text/csv');

$file = $client->files->upload(file: $param);
$fileId = $file->id;
```